A developer asks for a bug fix and, reviewing the result, finds the fix done as described plus a new test and a short documentation update in the repository's usual style. This pattern of unrequested additions is typical of Claude Sonnet 5.5 on coding tasks. Lowering effort makes it less pronounced but won't eliminate it, because it occurs at all effort levels and more at higher ones. For most teams, the extra tests, docs, and small supporting files are welcome.